Claude Opus 5.6 is, in Anthropic's words, "better at understanding charts, diagrams, and 3D designs." Anthropic made this claim in the changelog entry that announced the model, listing it in addition to the model's ability to work for hours with little steering on complex jobs. The same entry presented Opus 5.6 as an improvement on Opus 5.5 in coding and professional work.